Aiko and Ben join an insurance company's web team on the same day, and their admin hands both a workspace ID for calling Claude through Google Cloud. Aiko will write Python scripts, while Ben only wants Claude Code.

For Claude Models on Google Cloud (Anthropic managed), each developer does these steps in their own terminal, in order:

1. Set the project in gcloud with `gcloud config set project`.
2. Grant the account `roles/claude.user`, or ask an admin to do it if they lack permission to change the project's IAM policy.
3. Sign in with Application Default Credentials using `gcloud auth application-default login`.
4. Set `ANTHROPIC_GOOGLE_CLOUD_PROJECT` and `ANTHROPIC_GOOGLE_CLOUD_WORKSPACE_ID`.

Aiko completes all four. Ben does only steps 1 to 3, because Claude Code (version 2.1.307 or later) reads the project ID and workspace ID from its own settings file.